**Can cost move from one project to another in a Claude report?**

Two questions settle it: did the usage have a project when it occurred, and if not, is it from before December 15, 2026 (UTC)? Movement is possible only when the first answer is no and the second is yes. That case is older unassigned usage. Anything that was tied to a project as it happened never leaves that project, whatever its date. This is how usage is assigned to projects in the beta reports by project of Claude Platform's Usage and Cost Analytics API, which use the header `analytics-usage-cost-2026-08-24`.